**Web fetch reaches three platforms, web search four**

Web fetch, a server-side Claude tool, is generally available on the Claude API, Claude Platform on AWS and Microsoft Foundry, and absent from Amazon Bedrock and Vertex AI. Foundry's Hosted on Azure deployments take only its basic version, `web_fetch_20250910`. Web search is generally available on those three platforms plus Vertex AI, leaving out Bedrock alone. Vertex AI and Foundry Hosted on Azure are limited to the basic `web_search_20250305`, so the `_20260209` version with dynamic filtering cannot be used there.